# How to Run the First Month of a Claude Cowork Deployment

These steps follow the Evaluate phase, which is Month 1 of the rollout framework in Anthropic's guide "Deploying Claude across your organization." The goal is to bring a small group of champions, the early adopters who lead the pilot, to Level 1, the stage of getting familiar with Claude Cowork.

1. **Run a security review.** It is one of the four actions listed for this phase.
2. **Identify 2-3 champion teams.** Look for power users who are experimenting with the tool in their day-to-day work. Most already use AI for chat, and they become the first pilot leads. Let them surface use cases that matter to their function instead of prescribing them from above.
3. **Install pre-built plugins.** Pre-configured plugins give champions value in the first session and address the cold-start problem. According to the guide, a person who opens Claude Cowork with no idea what to do closes it, while one who types /morning-briefing and gets something useful in ninety seconds returns the next day. Anthropic's open-source plugin library covers sales, legal, finance, marketing, product, HR and more.
4. **Connect 1-2 core systems early.** The pre-built plugins are much more useful with real data and organizational context. A sales plugin that reads your most critical Salesforce dashboard is, in the guide's words, "categorically more useful than one that doesn't." Connections are also what make Level 1 possible, and users without them stay stuck at Level 0, which is chat.

Two signs are expected during the month: champions report back use cases, and people have their first "this saved me an hour" moments.